# Support reply: finding everything one Admin API key did, using the Compliance API Activity Feed

*Question: "I searched the Activity Feed for `admin_api_key_actor` to see what our Admin API key did, but our nightly script's Compliance API calls aren't in the results. Where did they go?"*

They are recorded under a different actor type. The `actor` object on each activity says who or what performed it, and an Admin API key can produce either of two types depending on the job. When an organization admin uses the key to manage users, invites, workspaces, or API keys, the entry is `admin_api_key_actor` and carries `admin_api_key_id`. When the key calls the Compliance API, the entry is `api_actor` and carries `api_key_id`.

Expect other traffic in the `api_actor` group. Compliance Access Key calls to the Compliance API land there too, as do Claude API requests made with a customer-issued API key, so look at `api_key_id` as well as the type.

To compare network origins, use `ip_address` and `user_agent`. Both are key fields on four actor types, each with its own identifier:

| `actor.type` | Identifier |
| --- | --- |
| `user_actor` | `user_id`, `email_address` |
| `api_actor` | `api_key_id` |
| `admin_api_key_actor` | `admin_api_key_id` |
| `unauthenticated_user_actor` | `unauthenticated_email_address` |

The last row covers actions that occur before sign-in completes, such as `sso_login_initiated`. A search on `email_address` misses those entries, because their email sits in `unauthenticated_email_address`.

Treat one address specially. On `platform_memory_store_created`, `platform_memory_created`, `platform_memory_updated`, and `platform_memory_deleted`, an `ip_address` of `0.0.0.0` means that no client address was recorded, and it does not show whether the user or Anthropic acted.